Nothing carries over between runs of a beekeeping app's report agent. Each time, it rediscovers that one sensor brand reports hive weight in different units. The developer assumes that fixing this needs serious infrastructure and keeps postponing it.

A memory system for Claude Fable 5 can be as simple as a Markdown file where the model writes notes. Claude Fable 5 performs particularly well when it can record lessons from previous runs and reference them later.

The store doesn't have to start blank. Existing history can seed it with this prompt, where `[X]` is the notes location:

```text
Reflect on the previous sessions we've had together. Use subagents to identify core themes and lessons, and store them in [X]. Make sure you know to reference [X] for future use.
```

The model reviews past sessions, delegates the search for themes and lessons to subagents (helper agents that take on subtasks), saves the results there, and is told to consult that location in the future.